**Signing in to a gateway while off the corporate network**

A developer who runs `/login` in Claude Code away from the company network or VPN often can't look up internal hostnames. Joining the network and trying again is the standard remedy. If the name that fails belongs to the Claude apps gateway, the error is `Could not resolve gateway host <host>`. If it's the proxy named in `HTTP_PROXY` or `HTTPS_PROXY`, where a wrong URL is also worth correcting, the error is `Could not resolve the configured HTTP proxy`.